Some users want to run an agent's email from a shell, with commands to create or list inboxes, search or read mail, send messages or replies, and manage drafts. AgentMail has an official command-line interface (CLI) for this. The AgentMail plugin in the Claude marketplace includes a component for working through that CLI, named `agentmail-cli`.